**Q: I believe the Anthropic Terraform provider lets me look up rate limits for one model using its alias rather than the full name. Have I got that right?**

You have. The `anthropic_rate_limits` data source takes an optional string argument, `model`, and it accepts both full model names and aliases. The result is filtered to the single rate-limit entry that contains that model.

```hcl
variable "model" {
  type = string
}

data "anthropic_rate_limits" "one_model" {
  model = var.model
}
```

Be aware of the failure case. The lookup returns 404 in two situations: when the model is not found, and when the model has no rate limits for your organization.